Teams that call Claude through Amazon Bedrock, bedrock-runtime included, or through Claude Models on Google Cloud (Google managed) work without workspaces. On those platforms, the credit token returned with a refusal is tied to their caller identity. The token belongs to fallback credit, which discounts cached tokens when the refused request is retried on a different model. Its status is beta there, and also on the Claude API, Microsoft Foundry, Claude Platform on AWS and Claude Models on Google Cloud (Anthropic managed).